**Finance wants a guarantee that no session costs a cent more than its cap. Can I promise that?**

**Answer:** No. A session budget in Claude Managed Agents (beta) triggers a pause, and it is measured at public list prices. When spend reaches the cap, the session and each of its threads pause. Any request already under way at that moment is allowed to complete, and the tool calls from those requests still execute, so the final total can land above the number you set.

Tell finance that the cap stops new work but allows some overshoot. Tell your security team something different: the budget governs money only. Until the cap is hit, it places no restriction on which actions the agent takes.